A team lead is bringing two junior programmers onto a project. One wants to understand why code is written a certain way, and the other learns best by writing parts of it himself.

Two official Claude Code plugins serve learning, and they work differently. Plugins are installable collections of skills, commands, agents and hooks. The plugin explanatory-output-style gives educational insights about code choices, which suits the first programmer. The plugin learning-output-style supports interactive learning by requesting contributions at decision points, which suits the second.

The claude-automation-recommender skill, from the claude-code-setup plugin in anthropics/claude-plugins-official, lists both under Learning & Guidance. In its quick reference, the plugin it recommends for learning or onboarding is explanatory-output-style. Each is installed by name:

```bash
/plugin install explanatory-output-style
/plugin install learning-output-style
```